**Our JWKS entry says `"alg": "RS256"`, but the identity provider now signs with PS256 using that key. Both are supported algorithms, so does Claude Platform OAuth care?**

It does. In Claude Platform OAuth (beta), the `kid` (key ID) in the client assertion's header must name a key in your JWKS, the key set for your issuer. When that key declares an `alg`, the declared value must be the algorithm that signed the assertion. A key marked `RS256` doesn't fit an assertion signed with `PS256`, so make the two agree.

While you're editing the set, confirm that every signing key has a `kid`. One key without it makes the entire JWKS unusable.